For data access, the best fit among Claude's building blocks is the Model Context Protocol (MCP). A quick request suits a prompt, and centralized context suits a Project. The two "specialized" needs go to different tools: specialized expertise is matched with Skills, and specialized tasks with subagents. Anthropic gives these pairings in the "Best for" row of the comparison table in its guide "Skills explained."